**Cleaning up by hand: four side effects on Terraform-managed Claude Managed Agents resources**

Teams sometimes tidy an Anthropic organization directly while the Anthropic Terraform provider still manages the same objects. Check these consequences first.

**The object comes back.** After someone deletes or archives a managed object outside Terraform, the next plan warns that it's gone and proposes creating it again. One case produces an error in place of that warning: the object is a service account, a workspace service account, or a federation resource, and the credential is a federation profile or login without `org:admin`.

**A deployment can stop.** Archiving or deleting the environment or vault behind an `anthropic_beta_deployment` makes its run fail in a way that retries can't fix, and the API pauses the deployment. Its read-only `status` reads `paused`, and `paused_reason` explains why. No apply resumes it; correct the cause, then unpause the deployment yourself.

**An archived memory store lingers.** Terraform stops managing a memory store once someone archives it. A later `terraform destroy` reports success while the store, along with any documents left in it, still exists. Removing them takes two API steps: list stores with `include_archived` to get the ID, then delete that store.

**An apply can erase what agents wrote.** Agents edit memory documents during sessions, so a configuration that also manages a document's content can overwrite those edits when you apply it after the cleanup. Guard each agent-owned document:

```hcl
resource "anthropic_beta_memory" "findings" {
  # other arguments omitted
  lifecycle {
    ignore_changes = [content]
  }
}
```